A home-repair advice app in Python leaves users staring at a spinner while the agent explains how to fix a leaking tap. The developer wants sentences to show up as they are written.

Claude Managed Agents (beta, header `managed-agents-2026-04-01`) offers event deltas, live text previews that each stream connection must request. In the Python SDK, pass `event_deltas=["agent.message"]` when opening the session-level stream, send the user's message inside the `with` block, then iterate:

```python
with client.beta.sessions.events.stream(
    session.id, event_deltas=["agent.message"]
) as stream:
    client.beta.sessions.events.send(
        session.id,
        events=[
            {
                "type": "user.message",
                "content": [{"type": "text", "text": "How do I fix a dripping tap?"}],
            },
        ],
    )
    for event in stream:
        print(event.type)
```

Order matters: a connection opened after a model request has started gets no deltas for that in-flight event, and missed deltas cannot be requested again. The buffered `agent.message` remains the final text.